`api.velocity.shop` is the address that a Claude connector called Velocity connects to. The connector shares its name with the Velocity app, a Shopify app for B2B brands that sell through sales reps. It comes as the included component of a plugin in the Claude marketplace, and that plugin is Velocity for Shopify.